With her wrist in a brace, a bookkeeper named Helen finds typing at her computer painful. She uses Claude in a browser every day and wants to speak her requests and hear the answers.

Voice mode, a beta feature on all Claude plans, provides spoken conversations on the web and in Claude Desktop. The steps are the same in both:

1. Log in to the Claude account and start a new chat.
2. Select the sound wave symbol in the lower right corner of the chat window.
3. Start talking. The spoken prompt automatically populates in the chat input.
4. Finish the prompt, and Claude responds to continue the conversation.

Claude then stays in voice mode until Helen clicks the "Stop" button in the lower right corner. The feature is built to work best from a phone, but it is available on her computer too.